The two routes of the Claude Tag Amplitude connector suit different needs. **Paste an API key** is the choice when Claude should be limited to read requests. It is also the choice when Amplitude hosts the organization's data in its EU data center, which is the case if you sign in at `app.eu.amplitude.com` rather than `app.amplitude.com`. **Sign in to Amplitude as Claude** fits when Claude should also build or change content, for example creating a chart or updating a dashboard, and it connects to Amplitude's US data center.